Family historians store interview transcripts in folders named after relatives. The developer of their research app plans two custom tools for Claude, one to list a folder and one to open a transcript.

One command of the Anthropic-defined text editor tool, `str_replace_based_edit_tool`, handles both. The `view` command is the tool's way of reading, and what it does follows from `path`. Given a directory, it lists the directory's contents:

```json
{"command": "view", "path": "src/"}
```

Given a file, it examines the file's contents, either in full or for a range of lines:

```json
{"command": "view", "path": "primes.py"}
```

In the research app, the paths would be a relative's folder and a transcript inside it. The application checks which kind of path it received, then returns a listing or the text in a `tool_result` block. The optional `view_range` parameter for line ranges applies to files only.